An agent that approves expenses needs two inputs: a policy to apply and receipts to judge against it. In the Claude Managed Agents cookbooks, `CMA_gate_human_in_the_loop.py` uses sample files for both. Twelve receipts sit in `inbox/receipts.jsonl`, and the policy is written in `policy.yaml`. These files make up the data for the "Gate, expense approver" example, and Anthropic's claude-cookbooks repository on GitHub keeps them in the folder `managed_agents/example_data/gate`.